Helping sales teams through the entire journey means covering everything from identifying opportunities to creating compelling presentations and understanding prospect engagement. One company envisioned reaching that scope by beginning with Claude-powered deep research capabilities and then expanding, so that research, strategy and execution formed a closed loop. This was the forward-looking vision of Tome as Anthropic's customer case study recorded it.